Starting a new project on Railway, deploying a service from a connected GitHub repository, redeploying a service, and managing feature flags are all tasks that a user can hand to Claude. The repositories in question are the user's own connected ones. Claude carries out these actions through the Railway connector, a Claude marketplace integration that works directly with the user's Railway workspaces.